A user about to end a Claude Code session may want a short handoff for the session that follows, recording where the project stands, what comes next and which context matters. A single slash command produces that concise document. It is typed as `/remember`, and it comes with the Remember plugin, which otherwise saves and restores sessions automatically through hooks.